**Q: A colleague says an MCP client's `client_id` can be a URL. I thought client IDs were always strings handed out by the authorization server. How does that work?**

Your colleague is describing Client ID Metadata Documents, one of three registration mechanisms in the Model Context Protocol (MCP) authorization specification (version 2026-07-28, HTTP-based transports). The client uses an HTTPS URL as its `client_id`. The authorization server detects that the `client_id` is formatted as a URL, fetches a JSON metadata document from that URL, and validates the metadata and the `redirect_uris`. Authorization servers and MCP clients SHOULD support this mechanism. The other two mechanisms are pre-registration and Dynamic Client Registration, which is deprecated.